**Code review: returning Wolfram Alpha output to Claude in Python**

The excerpt below comes from the April 3, 2024 Claude Cookbook recipe that exposes the Wolfram Alpha LLM API as the `wolfram_alpha` tool, using the `anthropic` Python SDK with `MODEL_NAME = "claude-haiku-5-5"`. Here `message` is Claude's first response, `tool_use` is the tool request block inside it, and `tool_result` is the text fetched from Wolfram Alpha.

```python
response = client.messages.create(
    model=MODEL_NAME,
    max_tokens=2000,
    tools=tools,
    messages=[
        {"role": "user", "content": prompt},
        {"role": "assistant", "content": message.content},
        {
            "role": "user",
            "content": [
                {
                    "type": "tool_result",
                    "tool_use_id": tool_use.id,
                    "content": str(tool_result),
                }
            ],
        },
    ],
)
```

**On `content`.** No parsing happens before the result is sent. Wolfram Alpha's reply is a single plain-text string whose parts are marked by labels such as "Query:", "Input interpretation:" and "Result:", with topic sections after them. Everything in that string reaches Claude. In the population example, that included a "Wolfram Language code:" snippet attached to the flags section and, as the last element, a link to the same query's result on the Wolfram|Alpha website.

**On control flow.** The recipe makes this call only when `message.stop_reason == "tool_use"`, which was the stop reason of the first response in the sample run. The second response in that run stopped with `end_turn` and held one text block, so the later loop that takes the first block where `block.type == "text"` captured the complete answer.

**On the outcome.** That text block opened with "According to Wolfram Alpha," crediting the tool. Its numbers, from India's 1.43 billion down to Pakistan's 241 million, were the ones in the tool's "Result:" section.